**Do workspace limits work the same on the AWS and Google Cloud versions of Claude?**

*I want a spend limit on our default workspace and rate limits on a few others. We run on both Claude Platform on AWS and Claude Models on Google Cloud (Anthropic managed).*

Two restrictions affect that plan. The first applies to both platforms: spend limits are not available for the default workspace on Claude Models on Google Cloud (Anthropic managed), nor on Claude Platform on AWS. The spend limit you want on the default workspace is therefore unavailable in either place.

The second restriction concerns Claude Platform on AWS, where per-workspace rate limit configuration is not available. You can't give your AWS workspaces their own rate limits, so that part of the plan also needs to change on AWS.